Before his first vulnerability scan, backend developer Omar goes looking for a place to paste an API key and choose a model for the scanner. He finds no such setting and wonders what he missed.

Nothing is missing. The Claude Security plugin for Claude Code makes no model calls of its own, so a scan in a session needs no separate API key or provider setting. The agents that hunt for vulnerabilities, verify findings, and write and review patches all run on the session's model.

To use a different model, Omar changes it at the Claude Code prompt before starting the scan:

```text
/model
```

He then runs `/claude-security`. There is one exception: a few supporting steps use the `sonnet` alias, a short name that Claude Code resolves to a model version, instead of the session's model.